The same workflow instructions can be more or less effective depending on which Claude model receives them. An organization that runs several models (Haiku, Sonnet, Opus) should therefore require tests across all of those it uses and not on a single one. This rule is part of the evaluation requirements for Agent Skills, alongside the suite of 3–5 representative queries that each Skill's author submits.